**Surely one harmless line like the SMTP username can't break startup? My self-hosted Claude Managed Agents server was fine until I merged this:**

```yaml
mail:
  username: mailer
```

That line is enough to stop it. As soon as any `mail` setting other than the password is present, whether it's `mail.username`, `mail.port` or another, the server won't start unless `mail.host`, `mail.from` and `mail.recipients` are all set. Either remove the block or complete it:

```yaml
mail:
  host: smtp.example.com
  from: cma-server@example.com
  recipients:
    - alerts@example.com
  username: mailer
```

If you keep `username`, also set `CMA_MAIL__PASSWORD` in the server's environment. The username and password go together, and with only one of them the server can't send email.